**`claude-gateway-task.json`: the ECS Fargate task definition for Claude apps gateway**

`claude-gateway-task.json` defines how the worked AWS example runs Claude apps gateway, the private endpoint for Claude Code sessions, on ECS Fargate. It names the `claude-gateway-execution` execution role and the `claude-gateway-task` task role, and runs one container, `gateway`, on port 8080 with `awslogs` logging. The example is not a supported production deployment.

```json
{
  "family": "claude-gateway",
  "networkMode": "awsvpc",
  "requiresCompatibilities": ["FARGATE"],
  "cpu": "1024",
  "memory": "2048",
  "runtimePlatform": { "cpuArchitecture": "X86_64", "operatingSystemFamily": "LINUX" },
  "executionRoleArn": "arn:aws:iam::<account-id>:role/claude-gateway-execution",
  "taskRoleArn": "arn:aws:iam::<account-id>:role/claude-gateway-task",
  "containerDefinitions": [
    {
      "name": "gateway",
      "image": "<account-id>.dkr.ecr.<region>.amazonaws.com/claude-gateway:<version>",
      "portMappings": [{ "containerPort": 8080 }],
      "secrets": [
        { "name": "GATEWAY_JWT_SECRET",   "valueFrom": "<gateway-jwt-secret ARN>" },
        { "name": "OIDC_CLIENT_SECRET",   "valueFrom": "<gateway-oidc-client-secret ARN>" },
        { "name": "GATEWAY_POSTGRES_URL", "valueFrom": "<gateway-postgres-url ARN>" }
      ],
      "logConfiguration": {
        "logDriver": "awslogs",
        "options": {
          "awslogs-group": "/ecs/claude-gateway",
          "awslogs-region": "<region>",
          "awslogs-stream-prefix": "gateway"
        }
      }
    }
  ]
}
```

Register the file with:

```bash
aws ecs register-task-definition --cli-input-json file://claude-gateway-task.json
```